Clone the repository, start Claude Code, clean up afterward: that is the default sequence when a cloud session executes on infrastructure you operate. Some teams need more, such as credentials provisioned for each session or a different checkout step entirely. Wrapper scripts, lifecycle hooks, and on-demand runner spawning are the extension points for those cases. The process that follows this sequence is the runner you deploy, and the Claude Code feature it belongs to is the self-hosted environment, available in public beta for Team and Enterprise plans.